A regional sales manager who spends long stretches on planes wants her morning prep to happen even when her computer is shut in a bag. On Claude Managed Agents (beta), Anthropic's managed agent infrastructure on the Claude Platform, the schedule is part of each agent's deployment. Shahboz Ibragimov, a business development representative on Anthropic's Japan team, wrote in October 2026 that his agents run on their schedule whether his laptop is open or not, even when it is offline.

He could schedule skills in Claude too, he noted, but each of those schedules was a task set up in his own app. On Managed Agents, he sets the cadence and timezone in the Console, next to the deployed agent's instructions and tools. He has no cron jobs, the timed jobs a person would otherwise set up separately, to maintain on the side.